The wage-hour-qa skill, part of the employment-legal plugin in Anthropic's anthropics/claude-for-legal repository, opens its statement of purpose by calling "It depends" true but unhelpful. Its goal is a jurisdiction-specific answer grounded in researched, cited primary sources, with a flag when the question is close enough to need human judgment. The skill does not state rules from memory. Its stated reason is that wage-and-hour thresholds, exemption criteria and final-pay timing change frequently and vary meaningfully by state.